Instructions for Claude, the account-wide instructions setting in Claude, is edited from Settings. The steps are:

1. Click your initials in the lower left corner.
2. Select "Settings," then "Your Claude."
3. Describe your instructions under "Instructions."

The older Settings layout uses different labels. In that layout, the page to select after "Settings" is "Account," and the field is named "Instructions for Claude."